**Q: I've worked with several MCP servers and I'm now evaluating Monk's. Which of its tools deal with invoices and conversations?**

Four tools on the Monk MCP server cover that area: `get_invoice`, `list_invoices`, `get_invoice_conversation` and `list_ar_conversations`. The first two are named for invoices alone, `list_ar_conversations` is named for conversations, and `get_invoice_conversation` has both in its name. They are among the ten tools named on Monk's listing in the Claude marketplace, which presents the server as a way for AI assistants to interact with the Monk Finance Platform. The listing gives the tool names only, without parameters or return values.